**Did anyone at Travelers say how the company approached picking AI partners? I'm curious whether that was an afterthought.**

It wasn't an afterthought, by Travelers' own telling. In Anthropic's case study on Travelers, Lefebvre, speaking for the company, said: "From the very beginning, we wanted to partner with leading AI organizations." The remark appears in the case study's account of how Travelers is bringing the innovation know-how it built over the past decade to deploy AI broadly and strategically across its business. The case study follows the quote with the January 2026 rollout of Claude assistants to nearly 10,000 Travelers engineers, data scientists, analysts and product owners.